**Memory stores on self-hosted environments: supported workers**

Memory stores (`memory_store` resources) work on self-hosted Claude Managed Agents (beta) environments through `EnvironmentWorker`, the SDK worker available in Python, TypeScript and Go. The worker that ships with the `ant` CLI does not mount them. Self-hosted memory stores are also unavailable in the C#, Java, PHP, Ruby and Rust SDKs.